"Do we still need this lookup table?" asks a developer on a wine-shop sommelier agent. The table maps each kind of Claude Managed Agents request to a beta header string, and the team consults it before every call, although all their traffic goes through the Python SDK.

They can drop it. The Claude SDK sets the right beta header per call: `dreaming-2026-04-21` for dreams, `managed-agents-2026-04-01` for sessions and `agent-memory-2026-07-22` for memory stores. Dreams are the research-preview jobs that rebuild a memory store from past session transcripts. Neither Python call below mentions a header:

```python
dream = client.beta.dreams.retrieve(dream.id)

session = client.beta.sessions.create(
    agent=agent_id,
    environment_id=environment_id,
    resources=[
        {"type": "memory_store", "memory_store_id": output_store_id},
    ],
)
```

The first call goes out with the dream header and the second with the session header.